# How to read scheduling changes from Zoom WebSocket events

These steps follow the WebSockets event reference in the partner-built Zoom plugin, which is kept in Anthropic's knowledge-work-plugins repository. The field lists come from its sample payloads.

1. **Open the envelope.** The reference gives all Zoom WebSocket events one structure. Read the string `event` to learn the event type, and treat the number `event_ts` as a Unix timestamp in milliseconds. Find the Zoom account ID in the string `payload.account_id` and the event's own data in `payload.object`.

2. **Take the details of a new meeting from `meeting.created`.** Scheduling a meeting triggers this event. Eight fields appear in the sample's `payload.object`: `id`, `uuid`, `host_id`, `topic`, `type`, `start_time`, `duration` and `timezone`.

3. **Compare new and old values on `meeting.updated`.** A change to meeting settings triggers it. The sample puts the meeting `id` and the new `topic` in `payload.object`, and the previous `topic` in `payload.old_object`, which sits beside `object` rather than inside it:

```json
{
  "event": "meeting.updated",
  "payload": {
    "account_id": "abcD3ojkdbjfg",
    "object": {
      "id": 1234567890,
      "topic": "Updated: Weekly Team Sync"
    },
    "old_object": {
      "topic": "Weekly Team Sync"
    }
  }
}
```

4. **Identify the removed meeting on `meeting.deleted`.** Deleting a meeting sends this event, and its sample object is limited to `id`, `uuid` and `host_id`. The topic and start time are absent from that sample. The field `id` is the one that the samples of all three events have in common.